`x-zoom-app-context` is the app context header, and it can be missing when a Zoom Contact Center web integration runs as a PWA (progressive web app). The Zoom plugin, partner-built and published in Anthropic's knowledge-work-plugins repository, explains in its Contact Center web troubleshooting guide that the PWA path does not provide this header consistently. The fix it gives has two parts used together: the `getAppContext()` call and a backend token decryption flow.